**Q: CI flags our captured Claude API conversation, and the only odd thing in the `prefix_diff.py` log is a line starting with `!`. Safe to filter out?**

Keep it, and fix the cause. `prefix_diff.py` compares consecutive captured request bodies for preserved thinking, the check that models such as Claude Fable 5.1 and Claude Haiku 5.5 apply to replayed `thinking` blocks. The `!` line is the chain line, printed as `CHAIN-BREAK`. One trigger is turns you already sent coming back with their thinking blocks changed in a way the API rejects, such as a block taken out of the middle or blocks reordered. Summarized messages left in the request are another. The line reports an actual break, so the script counts it in its exit status. Dropping blocks from the front or back is allowed.